**Q: I found the Zoom plugin for Claude on GitHub. Does it include a list of the methods a Zoom App can call, or is it only planning help?**

It includes one. The Zoom plugin is a partner-built Claude plugin in the anthropics/knowledge-work-plugins repository, meant for planning, building and debugging Zoom integrations. One of its skills is zoom-apps-sdk, and that skill has an API reference at `partner-built/zoom-plugin/skills/zoom-apps-sdk/references/apis.md`.

The reference covers the methods of the Zoom Apps SDK, the `@zoom/appssdk` package, and sorts them by category. Those categories include Initialization, Context, Authorization, Meeting Action, UI, Media, Communication and Layers APIs. Methods appear with short JavaScript calls on the `zoomSdk` object, such as `await zoomSdk.shareApp()` under Meeting Action APIs.